**I'm new to PowerPoint XML. What makes a shape count as a text box, and how is its text stored?**

The pitch-deck skill of the Pitch Agent plugin (anthropics/financial-services) flags a text box with `<p:cNvSpPr txBox="1"/>`, and gives the shape `prst="rect"` geometry and `<a:noFill/>`. The words live in `<p:txBody>`, which holds body properties, then `<a:lstStyle/>`, then paragraphs:

```xml
<p:txBody>
  <a:bodyPr wrap="square" rtlCol="0">
    <a:spAutoFit/>
  </a:bodyPr>
  <a:lstStyle/>
  <a:p>
    <a:r>
      <a:rPr lang="en-US" sz="1400" dirty="0"/>
      <a:t>Text content here</a:t>
    </a:r>
  </a:p>
</p:txBody>
```

Each paragraph `<a:p>` is made of runs `<a:r>`. A run has its properties in `<a:rPr>` and its text in `<a:t>`. Add new text boxes with python-pptx, and use this pattern to adjust existing ones.